**`source` in `anthropic_beta_rbac_roles`**

`source` is a read-only attribute on every item of the `anthropic_beta_rbac_roles` data source in the Anthropic Terraform provider, which is in public beta. It tells whether an RBAC (role-based access control) Role is built-in or custom, and it does so through two nested attributes, `built_in` and `custom`. The provider's documentation adds a warning: "More values of `type` may be added, so do not treat every role that is not `built_in` as `custom`."